**I always start Claude's reply for it to force a one-letter answer. That works on every model, right?**

No. The technique is called prefill, and some models don't support it. In the beta Claude Messages API (`POST /v1/messages`), prefill means making the final item in `messages` an `assistant` message. The response content continues immediately from that text, which constrains part of the answer:

```json
[
  {"role": "user", "content": "What's the Greek name for Sun? (A) Sol (B) Helios (C) Sun"},
  {"role": "assistant", "content": "The best answer is ("}
]
```

This works only on models that support prefill. On a model that doesn't, creating a message that ends with a partial `assistant` response returns a 400 error, so confirm support for your model before relying on it.